**Copied `https://api.example.com:443` into `allowed_hosts` for Claude Tag and it bounced. What format is expected?**

Use the bare hostname, `api.example.com`. The Claude Tag API (beta, Claude Enterprise organizations only) refuses a host written with a scheme or a port. It also refuses these entries:

- IP addresses and names with no dot
- `*` by itself
- `*.` wildcards that span unrelated owners, such as `*.com` or `*.github.io`
- Hosts that no credential can reach, such as Anthropic's own

A well-formed host can still fail. If the host or wildcard overlaps a block entry for port 443 in any of your Bundles, the API refuses it, even when the overlap covers only some methods or paths.